**The instructions in my Agent Skill only mention `analyze_form.py` by name. Is that enough for Claude?**

Add a verb that shows your intent, because a bundled script can be used in two ways. These two lines ask for different things:

```markdown
Run `analyze_form.py` to extract fields
See `analyze_form.py` for the extraction algorithm
```

The first tells Claude to execute the script. The second tells Claude to read it as reference, which suits complex logic. Running is the most common case and is preferred for most utility scripts because it's more reliable and efficient: when a script runs through bash, only its output consumes tokens. Make this choice explicit for each script the Skill includes.